A developer maintaining an internal wiki for a spreadsheet-assistant product is writing a short entry on each API feature the team uses, including how it handles data. The next entry covers the cache-miss debugging they just enabled, which is cache diagnostics: requests to `/v1/messages` that include the `diagnostics` object so the API can compare consecutive requests.

Its zero data retention (ZDR) status is eligible on a qualified basis, and restrictions apply to Covered Models. It is not HIPAA eligible. For this feature, Anthropic does not store the raw text of prompts or of Claude's outputs. What is retained, briefly, is a fingerprint of cryptographic hashes and token-count estimates, which allows comparison against the next request. The wiki entry should keep the word "qualified," and it should list ZDR and HIPAA separately because their statuses differ.